**Q: Removing a user from an RBAC group via the Claude API: what do I have to pass?**

Two IDs, both strings, and both placed in the URL path of the Remove RBAC Group Member endpoint. `rbac_group_id` identifies the RBAC Group, and `user_id` identifies the User being removed:

```
DELETE /v1/organizations/rbac_groups/{rbac_group_id}/members/{user_id}
```

The group ID comes first, after `rbac_groups/`, and the user ID comes last, after `members/`. A group ID looks like `rbac_group_012rppKaSVsmTo6NqRDXQXNF`, and a user ID looks like `user_01WxYzAbCdEfGhJkMnPqRsTu`. The endpoint serves Claude Enterprise organizations only and can't alter groups that an identity provider provisioned (source type `"scim"`).